In a multi-turn Claude conversation, requests may keep returning to the first model turn after turn, even after a fallback model has taken over once. The reason is missing memory: nothing has recorded the model that gave the answer. The beta client-side fallback middleware, which retries refused requests on a developer's list of models, keeps that record in a state object. Passing the very same state object on every request of the conversation fixes the problem.